Where does the answer sit in the JSON that comes back from Claude? It is the `text` value of a block inside the `content` array:

```json
"content": [{"type": "text", "text": "..."}]
```

The rest is surrounding information. For the stop value, such as `"end_turn"`, read `stop_reason`, which appears alongside `stop_sequence` and `stop_details`. For token counts, read `input_tokens` and `output_tokens` under `usage`. The top level also has `model`, an `id` like `msg_...`, `role` set to `"assistant"` and `type` set to `"message"`. Together these fields form a Claude Messages API response.